**Incident review (illustrative): a migration agent that kept quitting early**

*Background.* An overnight job uses Claude Opus 5.6 on the Messages API to migrate a large codebase, work that takes several hours of tool calls. An engineer added a task budget, the beta setting `output_config.task_budget` that gives Claude an advisory token allowance for the whole agentic loop.

*What happened.* The first attempt set `total` to 10000, and the request returned a 400 error. Every model that supports task budgets rejects a `task_budget.total` under 20,000 tokens. The engineer entered 20000, and the requests were accepted. The results were poor: one run declined the job, another migrated only a fraction of the code, and a third stopped with a partial result. The team spent a day adjusting other parameters.

*Cause.* A budget of 20,000 tokens is valid, yet clearly insufficient for multihour coding work. Given such a budget, Claude Opus 5.6 might decline, cut the scope aggressively, or stop early instead of starting something it cannot complete. When refusals or premature stops appear after a budget is introduced, the budget should be raised before anything else is debugged.

*Corrective steps.*

1. Remove `task_budget` and run a representative sample of migrations.
2. For each migration, add up `usage.output_tokens` from every request in the loop. That field covers text, thinking and tool calls, and the Python SDK exposes it as `response.usage.output_tokens`.
3. Add the tokens of each tool result appended between requests.
4. Set the first budget at the 99th percentile of those per-task totals.
5. Observe how the model's behavior changes, then move the budget up or down.

*Policy change.* Budgets now come from the team's measured distribution of task lengths, and a fixed default or a guess is no longer accepted.